**Questions and answers: how Jamf's Claude Cowork skills bring in data and input**

The answers come from Nick Benyo, Software Engineer on Jamf's Enterprise AI and Automation team, in his Q&A with Anthropic. Skills are the guided workflows Jamf builds in Claude Cowork.

**How do live context and human input show up in a skill?**
Benyo said MCP integrations appear almost like a heads-up display, the ask-question feature pauses for real input, and a visible checklist tracks a multi-step process. Together they supply structure, interactivity and live context in one place, which is why Cowork felt to him like a lightweight app framework instead of a chatbot.

**What does that look like in practice?**
Jamf's self-evaluation skill asks an engineer about a specific behavior for each competency, listens and presses for a concrete example, such as which code review, what feedback and what changed. It can bring up recently closed Jira tickets if the engineer gets stuck.

**Who approves researched answers?**
A person does. Jamf's vendor review skill researches a software vendor and drafts answers to a structured 12-question review, which manual research had often made late, then walks the reviewer through each for approval. Benyo said: "The human is still making the decisions. Cowork just makes sure the process doesn’t stall or come back with the wrong data."

**How might Jamf control where data is queried?**
Jamf was looking at plugins, which Benyo defined as bundles of related skills and configurations that ship as a unit. Through their MCPs and skill logic, plugins can set querying rules. One might use the data warehouse first for historical or aggregated data and live sources only for real-time needs.